A sales trainer with twenty years of experience and no programming background assumes that building anything for AI agents is closed to her.

According to Andrew Qu, Vercel's Chief of Software, some of the most popular skills on skills.sh, the registry he built for agent skills, are written by non-developers. A skill packages a process someone wants to embed into an agent. Qu said: "Skills have opened up the door for non-technical people with a background in a specific field to contribute to the AI ecosystem." He pointed to a marketer who had never written code before using Claude Code, then wrote a skill covering SEO, audits and backlinks; he has a couple of skills in the top 100. Qu has also seen legal, marketing and sales skills, so her sales process is the kind of material others have already encoded.